Under the portfolio-rebalance-review skill in Anthropic's Claude for Financial Advisors plugin, a declined save is not raised again in the same conversation. The advisor can still change course. If they later ask for the analytics or the comparison, or say yes after all, the skill treats that as agreement, because Step 6's close has already told them the analytics need a saved portfolio. Claude is then to save the portfolio, run the analytics and fold the results into the file already written.